**The trailing `other` arm when matching `MessageBatchResult`**

`other => eprintln!("[{id}] {}", other.kind())` is the final arm in an Anthropic Rust SDK match over results from Claude's Message Batches API. It receives requests that were canceled or expired, which fall under neither `MessageBatchResult::Succeeded` nor `MessageBatchResult::Errored`. Calling `kind()` reports which kind of result the line held.

```rust
let id = line.custom_id;
match line.result {
    MessageBatchResult::Succeeded(result) => println!("[{id}] {:?}", result.message.stop_reason),
    MessageBatchResult::Errored(result) => {
        eprintln!("[{id}] {:?}", anthropic::ErrorEvent::from(&result.error).kind());
    }
    other => eprintln!("[{id}] {}", other.kind()),
}
```